**Two tool calls at once in MCP sampling**

A question about both Paris and London can produce two tool requests in one reply to an MCP server's `sampling/createMessage` request. In the example, one `get_weather` call has the input city Paris and the id `call_abc123`, and a second has the city London and the id `call_def456`. Both sit in the same `content` array as separate `tool_use` blocks, told apart by `id`.

```json
[{"type": "tool_use", "id": "call_abc123", "name": "get_weather", "input": {"city": "Paris"}},
 {"type": "tool_use", "id": "call_def456", "name": "get_weather", "input": {"city": "London"}}]
```

Servers may offer tools only to clients declaring `sampling.tools`. Because protocol version `2026-07-28` deprecates sampling, new implementations SHOULD NOT rely on it.